An investor-relations tool has already uploaded a quarterly PDF to Claude Platform and holds the result in `uploaded`. The developer now wants a summary printed to the console from TypeScript.

A file stored with the Files API is used by calling `client.messages.create` with a `document` block beside a `text` block in the user content. The block's `source` has type `"file"` and carries the `file_id`. PDFs and text documents both use this shape.

```typescript
const response = await client.messages.create({
  model: "claude-opus-5-6",
  max_tokens: 16000,
  messages: [
    {
      role: "user",
      content: [
        { type: "text", text: "Summarize the key findings in this report." },
        {
          type: "document",
          source: { type: "file", file_id: uploaded.id },
          title: "Q4 Report",
          citations: { enabled: true },
        },
      ],
    },
  ],
});

for (const block of response.content) {
  if (block.type === "text") console.log(block.text);
}
```

`response.content` is a list of blocks, so the loop takes `block.text` from those whose type is `"text"`.